**A side panel that wraps and scrolls**

Nadia, a data analyst, shows query results in a panel beside her Claude Code transcript. She hard-coded 80 columns and 30 lines, so the table doesn't fit whenever the panel is a different size.

Her mod (a Claude Code plugin with hooks) can read the real size in its `ui.render` hook, which returns a tree of elements to draw. For the width of a `Pane` or the band, she draws to `e.props.bodyColumns`. For a `Pane` beside the transcript, `e.props.placement` is `'dock'`, and `e.props.scroll.bodyRows` is the number of rows the pane has for her tree.

```js
const width = e.props.bodyColumns
if (e.props.placement === 'dock') {
  const height = e.props.scroll.bodyRows
}
```

A tree taller than the pane scrolls as a whole. If Nadia wants everything visible at once, she trims the table to that row count.